**I assumed `completion/complete` in MCP returns a bare array of strings as its result. My parser fails. What does it really send back?**

The suggestions are an array, but they are nested. In Model Context Protocol version 2026-07-28, the result holds a `completion` object with three fields: `values`, the array of suggested values, plus `total` and `hasMore`. Read the strings from `result.completion.values`.

This response comes from a travel server after a user with origin `JFK` typed "Bar" as the destination:

```json
{
  "jsonrpc": "2.0",
  "id": 3,
  "result": {
    "resultType": "complete",
    "completion": {
      "values": ["BCN", "BGI"],
      "total": 2,
      "hasMore": false
    },
    "_meta": {
      "io.modelcontextprotocol/serverInfo": {
        "name": "travel-server",
        "version": "1.0.0"
      }
    }
  }
}
```

Next to `completion` sit `resultType`, which every MCP result has, and `_meta`, which here identifies the server.